Before an assistant places a paid print order, Hana wants the customer to see a dialog and approve it explicitly. She maintains the ordering tools for a small print shop and would rather not write the dialog's HTML from nothing.

Anthropic's `build-mcp-app` skill, part of the `mcp-server-dev` plugin, ships `references/widget-templates.md` for this. The file holds reusable HTML scaffolds for four kinds of widget, a widget being an interactive component that an MCP server renders inline in chat: picker, confirm, progress and display.

Hana needs the confirm scaffold, since the skill recommends a confirm dialog when a destructive or billable action needs explicit confirmation. The other three match other signals. A picker suits a list that Claude can't rank, such as files, contacts or records. Progress suits a long-running job the user wants to watch. Display suits spatial or visual output such as charts, maps, diffs and previews.